**Is there a way to keep people from hand-editing Claude's Slack settings that we manage from code?**

Use Claude Tag read-only mode. Claude Tag is Claude acting as a teammate in Slack, and its settings can be edited through the Claude Tag API (in beta, Claude Enterprise only), in claude.ai, or in Slack. The most recent change wins no matter where it originates, so a person can overwrite what your code stored. Read-only mode blocks most of those manual changes. The word is "most", not "all", so the mode is not a complete lock. The Claude Tag API can also audit settings, letting you see which ones apply and where each comes from.